**Partial updates in Update Slack Channel**

Update Slack Channel, the beta Claude API endpoint `POST /v1/organizations/claude_tag/slack_channels/{id}` for Claude Tag, applies a partial update. It treats an omitted setting and a null setting differently:

- A setting left out of the request stays unchanged.
- A setting sent as null is cleared, so the channel inherits it.

A request therefore only needs to carry the settings that should get a new value or be cleared.